Coverage of Managed Agents was added next to coverage of the Claude API in one Claude Code skill on April 8, 2026, in version 2.1.97, and the change was repeated in the release notes for 2.1.98. The skill was `/claude-api`. Also in 2.1.97, files ending in `.cedar` or `.cedarpolicy` began to be shown with syntax highlighting as Cedar policy files.